**I'm new to Agent Skills. Should I just attach every Skill I have to each request, to be safe?**

No. Including Skills that a task doesn't use impacts performance, so list only the relevant ones. An Agent Skill is a folder of instructions, scripts and resources that Claude can use through the Claude API's code execution tool, and combining several makes sense when one task crosses document types or domains. Good pairings include:

* Excel for data analysis with PowerPoint for the presentation
* Word for a report with export to PDF
* Your own domain logic with document generation

For the first pairing, the `container` value of a Messages request in Python looks like this:

```python
container = {
    "skills": [
        {"type": "anthropic", "skill_id": "xlsx", "version": "latest"},
        {"type": "anthropic", "skill_id": "pptx", "version": "latest"},
    ]
}
```